The `build-zoom-video-sdk-app` skill, part of the partner-built Zoom plugin in Anthropic's knowledge-work-plugins repository, declares a list of trigger phrases in its front matter. The phrases are "custom video", "video sdk", "build video app", "video session", "video chat", "video call", "video conferencing", "custom video ui", "twitter spaces", "clubhouse alternative", "audio-only room", "screen sharing", "virtual background" and "native video sdk". The skill itself is a reference for the Zoom Video SDK.